Claude Enterprise and Claude Teams have product interfaces that Anthropic does not treat as eligible for ZDR (zero data retention). A single exception exists, and it belongs to Claude Enterprise alone: Claude Code on Claude Enterprise comes with a ZDR offering of its own. That offering is distinct from legacy zero data retention (Legacy ZDR), is limited to qualified accounts on Claude Enterprise, and needs Anthropic to enable it separately.